**Q: I'm guessing Graphite's AI reviewer mostly leaves matter-of-opinion suggestions, the kind teammates argue about. Is that its focus?**

No. According to Anthropic's case study, the Claude-powered code reviewer from Graphite, the developer platform, focuses on objective bugs and not on subjective suggestions. The case study gives five examples of issues it addresses: function parameter ordering errors, copy-paste mistakes, security vulnerabilities, logic inconsistencies and best practice violations. A parameter ordering error, for instance, is a function's parameters ending up in the wrong order. These five are offered as examples of what the reviewer looks for in pull requests.